Each principal that authenticates from Claude Desktop on 3P needs permission to call the model on Google Cloud's Agent Platform (formerly Vertex AI). Who receives it depends on the setup: the Google group holding the users for in-app Google sign-in, or the service account for a key file. The minimum permission in a custom role is `aiplatform.endpoints.predict`. Without a narrower custom role, open the project's **IAM** page and assign Vertex AI User, whose identifier is `roles/aiplatform.user`.